Research preview is the current release status of MCP tunnels on Claude Platform. Developers who want to try the feature, including deploying its tunnel stack to Kubernetes with the Anthropic Helm chart, have to request access first through the form at claude.com/form/mcp-tunnels. Claude Enterprise has its own documentation for MCP tunnels, separate from the Claude Platform instructions.